A fantasy-worldbuilding tool mixes direct Claude API calls with an agent on Claude Managed Agents that researches medieval history online. Its developer plans to restrict the Claude Platform organization to her servers and needs to know what that restriction touches.

The IP allowlist (beta) accepts covered requests only from listed IP ranges. It applies whether a request uses an API key or a Workload Identity Federation token, which is a short-lived token used instead of a key. These endpoints are covered:

- **Claude API:** Messages, Message Batches, Token counting, Models, Files, and Skills.
- **Claude Managed Agents:** Agents, Sessions, Environments, Vaults, and Memory stores.

For Managed Agents, the check covers requests to those endpoints only. It doesn't cover the agent itself, and it doesn't apply to any networking in the Managed Agents runtime, so it won't limit where her research agent connects.